Feature parity on Claude Platform on AWS means that the first-party Claude API's features are available, except for those named in the platform's feature limitations. The coverage includes all tool use capabilities, the code execution tool that runs code in Anthropic's managed sandbox, SSE streaming for real-time responses, batch processing for high-throughput workloads, and the Files API for uploading files and referencing them across requests. Anthropic operates both platforms, so most new features arrive without a separate integration step.